When Claude Fable 5.2 declines a prompt in a history-documentary research tool, the user currently gets an apology and a dead end. The developer would rather give another model a chance at the same request.

Claude Platform calls this fallback. A declined request is marked `stop_reason: "refusal"`, and there are three ways to retry it on a different model:

1. **Server-side fallback.** This option is in beta and is available on the Claude API and Claude Models on Google Cloud (Anthropic managed).
2. **The SDK middleware.**
3. **Retry code that the developer writes.**

The platform narrows the choice, since the first option exists only on those two platforms. The developer also worries about wasting the long cached prompt that the tool relies on. Fallback credit addresses this by refunding the prompt-cache cost of switching models.